Aisha is building a weekly usage report for a consulting firm that runs Claude Desktop on third-party (3P). A colleague told her the logs now go to a bucket, but she needs to know where in it to look for a given afternoon.

The colleague added the OpenTelemetry Collector's S3 exporter to the logs pipeline as `awss3/claude`, with `s3_prefix: desktop` and `marshaler: otlp_json`. Once the collector has been restarted and someone runs a task or a Code session, files in OTLP JSON (the JSON encoding of the OpenTelemetry protocol) appear in the bucket under this path:

```
desktop/year=<YYYY>/month=<MM>/day=<DD>/hour=<HH>/minute=<mm>/
```

The year, month, day, hour and minute parts let her narrow the listing to one period. She should expect logs from other applications in these files as well if they feed the same pipeline.